Priya, a backend developer, asked Claude Code to add rate limiting to an endpoint. Claude replied with three tidy sentences. She asked the same session, "Are you sure this is right?", and took its yes as enough to commit.

Two things make that habit risky. A short summary from Claude Code can sit on top of many changed files, some minor and some major. The session that wrote and explained the change is also often not the best judge of it.

Priya should check twice before keeping the work. First she reads the change herself with `/diff`, which shows her uncommitted edits as lines removed and added. Then she runs `/code-review`, so that Claude examines the change again from a clean context, meaning one that holds none of this session's history.